When Claude API spans fail to join a trace started in a Go application, check whether the Anthropic Go SDK is sending a `traceparent` header. That header carries the trace context, and the SDK leaves it out when no propagator is registered, which is the default state of OpenTelemetry for Go. Registering the `propagation.TraceContext{}` propagator through `otel.SetTextMapPropagator` covers this requirement.

```go
otel.SetTextMapPropagator(propagation.TraceContext{})

client := anthropic.NewClient()
```